**Q: Am I right that Anthropic uses thumbs-down reactions as a stand-in for accuracy on its Slack data agent?**

Yes, together with corrections. Anthropic's data team said in its August 13, 2026 article that the telemetry it logs for Claude Tag feeds two views. The correctness view measures the rate of 👎 reactions and user corrections by domain, and it serves as the online proxy for accuracy between runs of the evaluation suite. The other view tracks adoption, which the team defines as the fraction of agent queries that route through the governed layer rather than ad hoc SQL, broken down by surface and domain.